**My pods get replaced on every deploy. Won't a Claude federation rule lose track of which Kubernetes workload is calling?**

No. In Workload Identity Federation (WIF) for the Claude API, the rule recognizes the workload by claims in its service account token. `subject_prefix` is checked against the `sub` claim, which has the form `system:serviceaccount:<namespace>:<service-account>`. `audience` should equal the audience you set on the pod's projected token:

```json
"match": {
  "subject_prefix": "system:serviceaccount:inference:inference-worker",
  "audience": "https://api.anthropic.com"
}
```

A replacement pod with the same namespace, service account and audience presents the same two values. Keep the match as specific as the workload allows, ideally the full namespace and service account name. Include `audience`, because without it the rule also matches the cluster's default-audience tokens.